A developer has dozens of regional drafting rules to enforce and is tempted to write them as ordinary sentences for a model to follow. Her fear is that rules far down the list will be ignored. EvenUp made this same choice in AI Drafts, its drafting product for personal injury firms, where Claude Sonnet writes each section by following state-by-state rules and conventions written in plain English instead of code. Emre Yamangil, EvenUp's Principal Machine Learning Engineer, stated the condition in Anthropic's case study: "That only works if the model obeys the fortieth instruction, buried deep in a long document, as faithfully as the first." His verdict was short: "Claude did." This is Yamangil's report of EvenUp's own experience, and the case study gives no version number for the Sonnet model that writes the sections.